In October 2024, an analyst at a market research firm was budgeting a large run of interview summaries. She wanted the strongest Claude model on offer and needed its price for work submitted in bulk and collected later.

Anthropic's October 8, 2024 announcement of the Message Batches API, which processes queries asynchronously at a discount, listed the figures. It described Claude 3.5 Sonnet as its most intelligent model to date, with a 200K context window. Batch input for Claude 3.5 Sonnet cost $1.50 per million tokens (MTok), and batch output cost $7.50 per million tokens. At those rates, a run using 10 million input tokens and 1 million output tokens would have come to $15 for input plus $7.50 for output, or $22.50 in total.